Easier governance for admins, a simpler setup for teams, and an easier way for end users to use Claude for work are the benefits that Anthropic attributes to bringing Chat and Cowork together as one experience. These are Anthropic's own claims about unified Claude, and it states them in the on-demand webinar "Unified Claude: What it means for admins."